# Worked Example: From Term End to Send Date in renewal-tracker

The renewal-tracker skill in Anthropic's claude-for-legal repository (commercial-legal plugin) turns one term-end date into three deadlines. Consider a hypothetical contract whose current term ends on 2026-12-31, with a 60-day notice period and notice by international registered post.

**Raw arithmetic.** Subtracting 60 days gives 2026-11-01, which is stored as `cancel_by_calendar`. That date is a Sunday. The skill calls a calendar date that falls on a weekend "the single most common way a renewal deadline gets missed" and wants the register to catch it once, when the entry is ingested.

**Business-day roll-back.** The register's cancel-by date must be the last business day on which notice is effective. Saturdays and Sundays roll back to Friday, and holidays roll back to the prior business day. The date never moves forward, since notice would then arrive after the window had closed. Assuming that Friday 2026-10-30 is not a holiday under the contract's governing law, it becomes `cancel_by_effective`.

**Transit time.** The default `transit_buffer_days` is 0 for electronic notice, 5 for domestic certified mail and 10 for international registered post, unless the contract specifies its own. With `send_by_effective = cancel_by_effective - transit_buffer_days`, the notice must be sent by 2026-10-20.

```yaml
  current_term_end: 2026-12-31
  notice_period_days: 60
  notice_method: "registered post"
  transit_buffer_days: 10
  cancel_by_calendar: 2026-11-01
  cancel_by_effective: 2026-10-30
  send_by_effective: 2026-10-20
  cancel_by_roll_note: "rolled back from Sunday 2026-11-01; verify against contract's business-day definition"
  cancel_by_provenance: "[model calculation — verify against the notice clause]"
```

The roll note explains why the two cancel-by dates differ, and the provenance tag keeps the verify flag attached to the computed date. The skill's transit-time rule is to fire urgency alerts off `send_by_effective`, because a tracker keyed to the received-by date misses the deadline.